Suppose a company with an existing discount finishes setup, sends traffic for a while, and only then asks about its discount. The earlier usage can't have the discount applied to it after the fact. To avoid that outcome on Claude Models on Google Cloud (Anthropic managed), the Anthropic-run Claude API reached through a Google Cloud project, talk to your Anthropic or Google Cloud account representative first, before subscribing in Marketplace or doing any other setup step.